**Q: I've got a client with three late invoices. I assume invoice-chase writes a separate reminder for each one so they're easy to track?**

A: No, it goes the other way. The invoice-chase skill, part of Anthropic's small-business plugin, tells Claude never to draft two separate reminders to the same customer in one batch. All of that customer's overdue invoices are consolidated into a single email that states the total amount and lists the invoice numbers. Your client would get one message covering all three invoices. The skill gives two reasons for the rule: two emails to the same person in one batch look disorganized, and they may trigger a spam filter.